# Decision guide: approval settings for a Claude ordering agent

Suppose several employees use a Claude agent to reorder supplies from a vendor website. The agent runs on the beta browser toolset in the Anthropic Python SDK, where each browser action is a member and an optional `confirm` callable approves or refuses calls.

**Should a person approve the purchase?** If so, pass `confirm`, since a toolset without it asks no questions. Submitting the order goes through an ordinary member such as `left_click`, and filling the form uses `type`. No member name marks a call as a purchase, and the same holds for sending a message or agreeing to terms. Because the SDK calls `confirm` before every call that is about to run, the callable can ask about those members. Add them to the set it checks:

```python
GATED = {"javascript_exec", "file_upload", "left_click", "type"}
```

The person is then asked about clicks and typing in general, including harmless ones.

**Should `javascript_exec` be enabled?** That depends on the network. Enable it only when egress rules hold the browser's outbound connections to the hosts the task requires. Without such rules, leave it at its default of off, because a script could send the page's content to any address the browser can connect to.

**Can employees share a toolset?** No. Each user gets their own. If `confirm` remembers approvals, build it with a factory function that returns a fresh callable holding no approvals, and call the factory once per toolset. In this sketch, `make_confirm` is that factory, `MyBrowser` is your driver subclass, and `url_policy` is your check on `navigate` URLs:

```python
def toolset_for_user(backend):
    return MyBrowser(backend, confirm=make_confirm(), url_policy=url_policy)
```

Each call to `toolset_for_user` yields a toolset whose approvals start empty.